A failed attempt to add people to a group may still have added some of them, and the Claude Compliance API records such an attempt with that caveat. In the feed at `GET /v1/compliance/activities`, the entry's optional `member_ids` names everyone the request tried to add, which is a list of attempts rather than of outcomes, and `group_id` names the group. A reader should therefore not conclude that nobody was added after seeing this entry, whose type is `group_member_addition_failed`.